**Decision guide: which credential manages the IP allowlist?**

The beta IP allowlist endpoints of Anthropic's Admin API read and replace an organization's list of permitted address ranges. The right credential depends on the organization type and on whether the tool reads or writes.

**Do you have only an individual Claude Console account?** Set up an organization first, and then get a credential for it.

**Is it a Claude Console organization?** For reading, any of these works:

- An access token with the `org:admin` scope
- A Console Admin API key
- A personal key or service account key, provided that it isn't scoped to a workspace and its linked account has the admin role

Replacing the list narrows the choice to one: use an access token. Watch the environment when you do. The SDK and the `ant` CLI take a token from `ANTHROPIC_AUTH_TOKEN` or a key from `ANTHROPIC_API_KEY`, and the key wins when both variables are set. Unset `ANTHROPIC_API_KEY` so that the token is sent.

**Is it a Claude Enterprise organization?** The credential is an Enterprise Admin API key, which the primary owner creates in claude.ai. It must be created in the organization whose list you want to manage, since it reaches that organization's list and no other. Pick the scope by task:

| Task | Scope |
| --- | --- |
| Only read the list | `read:ip_allowlist` |
| Read and replace the list | `write:ip_allowlist` |
| Read the list along with other organization data | `read:org_audit` |

A tool that updates ranges has to read before it writes, and `write:ip_allowlist` covers both operations, so one scope is enough for it.